**`max_retries=10` and the retry layer above it (Managed Agents, Python)**

`max_retries=10` is the first of two retry layers in the Python reference tool loop for Claude Managed Agents (beta; Python 3.11+, `anthropic` 2.19.0+), and it is set when the client is built. The second layer is the loop's own `send` helper, which repeats `sessions.events.send` every 10 seconds after a 408, 409, 429 or 5xx error. An `APIError` without a status code is read as 500 and is therefore retried too.

```python
sessions = AsyncAnthropic(max_retries=10).beta.sessions
# inside send(), on APIError:
status = getattr(error, "status_code", None) or 500
```